**Q: Our NCR hasn't been approved yet, so I figure Claude for Manufacturing can't start the root cause investigation at all. True?**

That's mistaken. The investigation can go ahead as a draft, because gathering evidence does not need to wait for sign-off on the NCR (nonconformance report). What the root-cause-capa skill gates on the NCR's `approval_state` is the customer-facing work. Under the contract in `shared/contracts/ncr.md`, an NCR that isn't `approved` blocks three things: the 8D corrective action report, the customer-facing pack, and the redaction diff that shows what is removed from the internal 8D for the customer. Claude is told to state which condition blocked the 8D and still produce the ranked candidate causes and the evidence appendix as a draft. Nothing built on an unapproved finding goes further than that.